# Worked example: what an Anthropic Console API key leaves out of Claude Code

Priya runs Claude Code with an Anthropic API key, which puts her on the Anthropic Console route. Signing in to a Console account without a key would be the same route. The alternative is a Claude subscription: a claude.ai account on Pro, Max, Ultra, Team, or Enterprise. She checks four wishes against both.

**Remote Control and Claude Code on mobile.** Both require signing in with a claude.ai account, so her key cannot reach them. The same holds for cloud sessions, cloud scheduled tasks (`/schedule`), Ultrareview, MCP events, the Chrome extension, computer use, voice dictation, `/access`, `/eval-builder`, and Artifacts, which is offered on Pro, Max, Ultra, Team, and Enterprise.

**Code Review.** A claude.ai sign-in is necessary but not enough. Code Review, PR Steward, and Claude Approvals are for Team and Enterprise plans, so a Pro, Max, or Ultra account would not unlock them.

**The Code tab in the desktop app.** Claude Code Desktop normally needs a claude.ai sign-in, but it is the partial exception. Claude Desktop on 3P runs the Code tab on the Claude API with an Anthropic Console API key, which she already has.

**Fast mode.** Her Console route supports it, though Opus 5 needs provisioning. On a Team or Enterprise subscription it is Owner-enabled.

Her key covers two of the four wishes. Remote Control and mobile need a claude.ai account, and Code Review needs that account to be on Team or Enterprise.